**Q: Do I have to hand over sample documents during the litigation-legal interview, or pick from fixed answers?**

Neither is forced on you. The `cold-start-interview` skill in the litigation-legal plugin (anthropics/claude-for-legal) tells Claude to offer defaults and to capture freeform overrides, so you can accept a suggested answer or describe your practice in your own words.

At each section of the interview, Claude is also told to ask for seed documents, such as the seed brief in house style on the firm associate path. The request is meant to be non-pushy. The skill does have Claude mention the benefit, which is that sharing these documents sharpens every downstream skill in the plugin.